# Optional or nullable: modeling absent data in Claude structured outputs

A schema designer must decide how to represent a value that the input may not contain, such as a job posting's salary. In Claude's structured outputs, which include JSON outputs and strict tool use (`strict: true`), that choice touches completeness, ordering and complexity.

An *optional* property is left out of `required`. A *required, nullable* property is always present and may hold `null`:

```json
{
  "type": "object",
  "properties": {
    "role": { "type": "string" },
    "salary": { "type": ["string", "null"] }
  },
  "required": ["role", "salary"],
  "additionalProperties": false
}
```

**Completeness.** The second style is good practice on any model, as a guard against losing values. On Claude 5.5 and earlier models, however, a property that allows `null` counts toward the limit on union types.

**Ordering.** JSON outputs emit required properties in the sequence of the schema's `properties`, so `role` precedes `salary` above. With most schemas an optional property has no fixed position, and strict tool inputs follow no set order. Reading by key works in every case.

**Complexity.** More complex schemas take longer to compile, so the API bounds them in three ways. A request may hold at most 256 tools with `strict: true`, which is the sole explicit limit. Compiled schema size is subject to internal limits. Compilation times out at 180 seconds. Some rules and limits differ on Claude 5.5 and earlier models.

Optional parameters and union types are among the features that interact, along with nested objects and tool count, to enlarge the compiled result disproportionately. Exceeding the internal limits yields the 400 error `Schema is too complex for compilation.`, and a very large result might reach the timeout despite passing the explicit check. A simpler schema resolves either outcome.